**I'm new to MCP. Do extensions go through stages of some kind, or are they simply released?**

They go through stages. SEP-3392, a Final Model Context Protocol (MCP) proposal created on 2026-09-25, set out a maturity lifecycle for extensions. Experimental is the starting point. An extension may advance from there to Beta, and after Beta it either becomes Stable while remaining an extension or is promoted into the core specification.

The stage settles three questions: which protocol changes are allowed, who approves those changes, and how much stability someone implementing the extension can count on. For example, an Experimental extension can change in any way without notice, while a Stable one keeps its behavior fixed within a protocol revision.